**`allowed_domains` as the reason `auto` suffices**

`allowed_domains` on `web_fetch` limits the sites a Claude Managed Agents (beta) agent can open. In the support-agent example it holds only the help center, shown here as Python `configs` entries:

```python
{"name": "write", "enabled": True, "permission_policy": {"type": "auto"}},
{
    "name": "web_fetch",
    "enabled": True,
    "allowed_domains": ["help.example.com"],
    "permission_policy": {"type": "auto"},
},
```

A customer's ticket that steers the agent to these two tools can result only in changed sandbox files or opened help center pages. Neither tool therefore needs `always_ask`, and `auto`, where the server evaluates each call, is enough.